An agent that runs arbitrary bash can read its container's environment, so what matters is which credential it finds there. If it finds only its own session's token, other sessions' work and memories stay out of reach. The environment key, which can only claim work and is rejected by the memory endpoints, stays in the `start.sh` poller. The org credential from `ant auth login` or `ANTHROPIC_API_KEY`, used for `ant apply` and session creation, never touches the sandbox host. This three-credential split is the design of Anthropic's claude-quickstarts docker-memory demo.